Viktor builds an automated code reviewer. When a change touches many files, his tool splits it into pieces, and it misses cases where an edit in one file breaks another. He is looking for a team that solved this.

The customer behind the Devin Review agent described such a case in Anthropic's 1M context announcement, saying Claude Opus 4.6 with the 1M context window made the agent "significantly more effective." Large diffs, the listings of code changes under review, did not fit in a 200K context window. The agent had to chunk its context, which led to more passes and loss of cross-file dependencies. The customer's new method: "With 1M context, we feed the full diff and get higher-quality reviews out of a simpler, more token-efficient harness." For Viktor, the equivalent step is sending Opus 4.6 the whole diff at once.